**Q: My `ant` install is pretty old. Does the version matter for Claude Models on Google Cloud (Anthropic managed)?**

It matters a lot. Use the latest release of the `ant` CLI, which for this platform means 1.43.0 or later. `ant apply` has its own version requirement, which is one more reason to run the newest build.

The hazard is greatest before 1.39.0. Those versions ignore the Google Cloud settings, such as the project and workspace ID, and they may send your requests to the Claude API when you meant them for the Anthropic-operated service reached through your Google Cloud project. After upgrading, run `ant auth status` and check that `Google Cloud` is the active credential.